**Taking away `send_email` versus finding one tool in a large library**

A support app built on the Claude API wants `send_email` gone as soon as a ticket closes. The app knows the moment and should announce it, which makes this a matter of control. A second app has a large library of tools and wants Claude to locate the relevant few unaided, which is discovery. The discovery case calls for the tool search tool. The control case, like a mode switch or a resource coming available, calls for mid-conversation tool changes, a beta feature that Claude Sonnet 5 does not support.